# Comparing Zoom's four `chat_message` scopes

The Zoom plugin for Claude, kept under `partner-built/zoom-plugin` in the GitHub repository anthropics/knowledge-work-plugins, includes a reference of Zoom's classic OAuth scopes (`skills/oauth/references/classic-scopes.md`). A scope is a named permission, and the reference pairs each one with its associated APIs. Four scopes govern team chat messages. They differ on two axes: viewing versus managing, and the current user versus all users.

| Associated API | `chat_message:read` | `chat_message:read:admin` | `chat_message:write` | `chat_message:write:admin` |
|---|---|---|---|---|
| Whose messages | current user | all users | current user | all users |
| Get a message, Get a forwarded message, List user's chat messages | yes | yes | yes | yes |
| Retrieve a thread, List a user's chat sessions | yes | yes | no | no |
| List reminders | yes | no | no | no |
| List bookmarks, List scheduled messages | yes | no | yes | no |
| Send, update, delete or react to a message | no | no | yes | yes |
| Mark message read or unread | no | no | yes | yes |
| Send a chat file, Upload a chat file | no | no | yes | yes |
| Create or delete a reminder, add or remove a bookmark, delete a scheduled message | no | no | yes | no |

"No" means that the API is absent from that scope's list. The admin variants reach more users but list fewer APIs, because neither one includes anything for reminders, bookmarks or scheduled messages. Those APIs appear only under the two current-user scopes.